An administrator who has limited model choice in Claude Code through `availableModels` may need stricter control in two ways. If every listed model ID should allow just the exact version it names, the key to set is `availableModelsMatch`. If a particular model must be unavailable even though the `availableModels` list would allow it, the key is `deniedModels`. Each of these is read only from the managed settings your organization deploys, not from `~/.claude/settings.json` or a project's `.claude` settings files.